**As an admin, can I force Remote Control auto-connect on for developers who switched it off in Claude Code?**

That depends on where you set `remoteControlAtStartup` to `true`. For terminal sessions, there are two administrator routes.

With an MDM policy or a managed settings file that Claude Code applies, auto-connect turns on even for developers who picked `off` for **Enable Remote Control for all sessions** in `/config`.

With server-managed settings alone, developers who picked `off` stay off. Those who haven't picked `on` or `off` get asked by Claude Code before it enables auto-connect. This behavior requires Claude Code v2.1.339 or later.

Keep in mind that a `false` in a repository's project or local settings turns auto-connect off for that repository, even over a managed `true`.